A user who can give only a product name for their claims system still leads Claude to a read connection, because the fraud-detection skill in anthropics/healthcare holds that such products run on SQL databases. Unknown table names are found with a web search for "<product> data dictionary claims tables". Two starting points are given: `claim`/`claimdetail` for QNXT and `CMC_CLCL_CLAIM`/`CMC_CDML_CL_LINE` for Facets. Besides those two, the skill's LOAD-CLAIMS guide lists HealthEdge/HealthRules, Epic Tapestry, Availity and Plexis.